Eight tool names on one Claude marketplace listing can be sorted by their wording. The import names are `picsart_media_import_figma_paint` and `picsart_media_import_svg_path`. Fonts appear in `picsart_media_discover_fonts` and `picsart_media_list_fonts`. The "get" names are `picsart_media_get_capabilities`, `picsart_media_get_recipe`, and `picsart_media_get_scene_schema`, and the remaining one is `picsart_media_expand_scene_ref`. All eight are listed as tools of the Picsart Media Studio plugin.